A print shop found two identical poster jobs in its queue the morning after its Go service crashed. An agent submits those jobs through a custom tool, a function that the shop's application runs, served by the session tool runner in the Claude Managed Agents SDK. The duplicate follows from how the runner recovers: a tool that was running when the process died runs again. Custom tools therefore have to be safe to repeat. The shop's function can check whether the order already has a job before it adds one.

Large posters raise a second limit. The runner gives each call 325 seconds. In Go, `ToolTimeout` changes that value. For longer calls in a client that real users depend on, the alternative is to build on the reference custom tool loop, which is provided for Python and TypeScript.